When a new head chef takes over, a meal-kit company wants Claude's configuration in `#recipe-testing` back to a blank slate without losing what Claude remembers there. The developer needs a "start fresh" button for the internal admin panel.

With the Claude Tag API (beta, Claude Enterprise organizations only), the button should perform a channel reset, which keeps the channel's sessions and memory. It clears each setting except a reply mode, which can't be cleared. If that request returns `runner_pool_restricted`, the button resends it without the environment setting.

Two consequences belong in the confirmation dialog. First, after the reset the channel inherits whether Claude is on, so its state no longer comes from its own setting. Second, clearing settings leaves the channel's own Claude Tag Bundle attachments in place. To remove those as well, the button has to detach each Bundle separately.